**Decision guide: Office add-in or Microsoft 365 connector in Claude for Government?**

Two Claude for Government features involve Microsoft 365. The choice depends on where the user works and what Claude needs to see.

**The user wants Claude next to a file being edited.** Choose Claude for Microsoft 365. This Office add-in opens a Claude pane alongside the open workbook in Excel, document in Word, or presentation in PowerPoint. An analyst who wants help with the spreadsheet on her screen fits this case.

**The user wants Claude Desktop to read agency content.** Choose the Microsoft 365 connector, which gives Claude Desktop read access to the agency's Outlook, OneDrive, SharePoint, and Teams content. It is a distinct feature with its own setup, so an agency that wants both sets up each one.

An agency that chooses the add-in has these matters to settle before deploying it:

- *Does the agency have access?* Claude for Microsoft 365 is in early access in Claude for Government. The request goes to the agency's Anthropic representative.
- *Who should have it turned on?* Under Product availability, the **Claude for Microsoft 365** switch can be enabled for everyone or for one group. Its default is off. Until it is on, anyone signing in from the add-in is told that Claude for Microsoft 365 is not turned on for their organization.
- *Are the accounts ready?* Users sign in with their Claude for Government accounts. Every one of them must be covered by a routing rule and have a seat tier in which at least one model is enabled.

The switch and the accounts belong to the agency's Claude for Government administrators.